**Am I right that a Zoom RTMS app is limited to a single media connection, even if it wants audio and transcripts?**

No. The RTMS connection reference in the Zoom plugin (part of Anthropic's knowledge-work-plugins repository) describes Split mode, which uses one connection per media type, and notes that the RTMS media server supports multiple connections carrying different media types. An app that wants audio and transcripts could therefore open one media connection for each. The reference calls Split mode the best choice for most use cases. The alternative it lists is Unified mode, where all media share one connection.